**Auditing the tool calls of a research subagent**

Imagine a multiagent session in Claude Managed Agents (beta) where a research subagent comes back with a surprising report, and you want to see which tools it called and how it reasoned. The session-level stream, called the primary thread, won't give you that level of detail, since it receives just the critical events proxied from other threads. Each agent works in a thread of its own, so find the research subagent's thread and either stream or list what it recorded. Those are its session thread events.